**Why Claude Code sessions compact at different points**

Two Claude Code sessions may start summarizing their history at different token counts. Two things decide where automatic compaction runs: which model the session uses and how it is configured. A change of model can therefore move the point, and so can a setting made with a command like `/autocompact 500k`. The boundaries that each model starts out with are called its default auto-compact thresholds.